During a trial run in shadow mode, a podcast network's developer finds a hole in his records. Producers attached several very large files on claude.ai without trouble, yet his screening server logged nothing for them.

This is how file checks (beta, Claude Enterprise, not open to every organization) handle size. A covered file above the organization's size limit produces no file frame, the request that would carry its details to the AI security server. His server therefore never judges it.

By default, Anthropic refuses such a file. It doesn't refuse it in three cases: in shadow mode, outside the rollout percentage, or under **Allow with no check**. In each of those, the file goes through unchecked.

Once the network enforces verdicts outside shadow mode, oversized uploads inside the rollout percentage will be refused unless **Allow with no check** is chosen.